Failing fast, with a single attempt and no repeats, is not the default behavior of the Anthropic PHP SDK. Out of the box, a Claude API request that hits a retryable error is sent at most three times: the original try and two retries. A script that should surface the first error immediately creates its client with zero retries through the `maxRetries` request option. The same option works in the other direction on a single call, where passing `requestOptions: RequestOptions::with(maxRetries: 5)` allows five retries for that request.

```php
use Anthropic\RequestOptions;

$client = new Client(requestOptions: RequestOptions::with(maxRetries: 0));
```